**Where's the settings page for Claude in one channel? I've looked all over Slack.**

It lives on claude.ai, not in Slack, and it's called the channel's Configure page. Claude Tag gives you two ways to reach it. Every reply Claude posts in the channel has a **Configure** link in its footer. Or send this in the channel and Claude answers with a link:

```
@Claude !configure
```

To edit the channel's settings there, you need to be in that channel and also be a member of your company's Claude organization. The exception is when an admin has restricted editing to admins, in which case ordinary members can't make changes.